Ravi has worked on one accounting app for months, and he wonders whether the notes file that his assistant keeps has grown past what gets loaded. In Claude Code, auto memory's `MEMORY.md` has a load limit of 200 lines or 25KB. Version 2.1.354 added a start-up warning and a line in `/status` that appear when the file is over that limit, so Ravi can find out by starting Claude Code or running `/status`.

He also tends to leave a conversation open in the desktop app and pick it up again in a terminal. The same release added a notice for resuming a conversation in a terminal while it is still open in the desktop app or another terminal, because the two can't see each other's work.